A plant's automation engineer is about to write her first script against the CAD tool and hopes to point it at a design file on a shared drive overnight, with nobody at the workstation.

The Claude for Manufacturing plugin's CAD adapter reference rules that out: Fusion must be open with the document active, and there is no file-only path. This is one item in a list of behaviors observed on the live Fusion connector, the tools `fusion_mcp_read` and `fusion_mcp_execute` using the script feature type. The reference says each listed behavior has produced a wrong answer or a lost call, and it says to read them before the first call. The connector works only with the desktop app, not Fusion's web client. If the document is not open, the skill says so and stops, treating it as an unmet precondition.